**Q: My Go MCP server builds to `./weather`. Can I put that relative path in the Claude for Desktop config, and what other fields does the entry need?**

Use the absolute path to the compiled binary. The Go weather server's entry in `claude_desktop_config.json` has only one field, `command`:

```json
{
  "mcpServers": {
    "weather": {
      "command": "/ABSOLUTE/PATH/TO/PARENT/FOLDER/weather/weather"
    }
  }
}
```

This tells Claude for Desktop two things: there is a Model Context Protocol (MCP) server named "weather", and it should be launched by running the binary at that path. To find the path, go to your project directory and run `pwd` on macOS or Linux, or `cd` in Windows Command Prompt, then append the binary's name. Windows paths also need double backslashes or forward slashes and the `.exe` extension. Restart the app after saving.